While reading a game server's code, Priya notices that the function handling a certain in-session message can be called on a brand-new connection. No line asks whether the connection has gotten far enough for that message to make sense.

The early reachability audit of the attack-surface-analysis skill, part of the Claude Security plugin for Claude Code, calls this a **missing state guard**: the handler is dispatchable in states where the message is not valid, and nothing checks. It is one of three state-ordering gap shapes, and every such gap is a finding.

A related pattern the audit watches for is a dispatch table that registers handlers for all states and leaves state checking to each handler. For Priya's case, the audit would name the smallest fix, such as adding the state guard, without designing or applying it.